**Spotting Claude Code sessions that export no telemetry**

A Claude Code session can silently export no telemetry when a configured helper fails, which leaves the gap easy to miss. Version 2.1.275 (September 17, 2026) addressed this by showing a warning when the session starts. A user who sees that startup warning knows to look at the failing piece of configuration, which is `otelHeadersHelper`.